Priya, a medical writer at a small device company, is drafting a trial protocol and wonders how much space the back-office parts should take: the rules for mistakes, for publishing, and for investigators' money. The clinical-trial-protocol skill in Anthropic's life-sciences repository on GitHub gives a target for each. Its Step 4 file, `04-protocol-operations.md`, tells Claude to write Section 10.10 Protocol Deviations at about 30 lines, Section 10.11 Publication and Data Sharing Policy at 40 lines, Section 10.12 Conflict of Interest Policy at 30 lines, and Section 10.13 Additional Considerations at 20-40 lines. These sit inside Section 10, Supporting Documentation and Operational Considerations. Priya can install the skill in Claude Code from the life-sciences marketplace:

```bash
/plugin marketplace add anthropics/life-sciences
/plugin install clinical-trial-protocol@life-sciences
```